**One request finishes the turn and exhausts the budget**

Sometimes a thread's last model request does two things at once: it completes the turn and pushes a Claude Managed Agents (beta) session past its spend cap. The thread's `session.thread_status_idle` event then says `end_turn`, so a watcher reading only thread events would miss the pause. The dependable signal is `budget_reached` in the `stop_reason` reported for the session as a whole.